**Reading the cause in a "was not uninstalled" message**

*Q: What can the middle part of Claude Code's `"<plugin>" was not uninstalled:` error say?*

When a settings file is responsible, the message names it and gives one of four causes:

- `it is still switched on in <file>, although the settings change reported no error`: the write reported success, yet the entry remained on read-back.
- `it is still switched on in <file>, and the settings change failed (<error>)`: saving failed, and the parentheses say why.
- `<file> is there and could not be read`: the file couldn't be read as settings, such as invalid JSON, so it may still enable the plugin.
- `<file> (not read: it is on a network path or is a link to one, or could not be checked)`: the project or local settings file, or its `.claude` folder, links to a network location, or the path couldn't be examined.